**Q: Am I right that in the tinyshop sample a customer can't reuse a coupon by typing it in a different case?**

Yes. Rule 9 in the `RULES.md` of tinyshop, the made-up shop service in Anthropic's claude-cookbooks repository, says a customer uses a coupon at most once, whatever the letter case. An expired coupon is refused as well.

The other money rules are equally specific. Amounts are whole cents, and a fraction of a cent rounds half up. Tax is charged once, on the goods after discounts. The refunds on an order never add up to more than was captured for it, which means the limit applies to the total of all refunds on that order.